**My Zoom integration gets a 403 even though the token is fresh. What could be behind it, and what do I do about each cause?**

Look at the error name that comes with the status. The authorization-patterns reference in the partner-built Zoom plugin for Claude lists three common 403 errors, each with its own cause and fix:

- `insufficient_scope`: the token is missing a required scope. Request additional scopes.
- `forbidden`: the user lacks access to the resource. Check the user's permissions.
- `access_denied`: the operation is admin-only. Use an admin account.

A scope is a permission attached to the OAuth token, such as `meeting:read`. Requesting more scopes is the listed fix for `insufficient_scope` only; the other two errors concern the user or the account.